Kenji is a postdoc who uses Claude.ai on his own account. He has a .h5 file from a single-cell RNA-seq experiment and has been describing his filtering steps to Claude in long messages. He wants Claude equipped for this job properly, and he doesn't use Claude Code.

As an individual Claude user, he can add the single-cell-rna-qc skill himself. The skill gives Claude the ability to perform quality control on single-cell RNA-seq data using scverse best practices, MAD-based filtering and comprehensive visualizations.

Kenji first downloads the skill's ZIP file. Next he opens skills in Claude and selects Add. He chooses the upload option, then selects the skill zip file. If skills or Add isn't visible, he searches Settings for "Code execution" and makes sure it's on; someone on a Team or Enterprise plan contacts their team admin instead.